**Q: What does a Slack user see if the agent's session dies halfway through an analysis in the Claude Cookbook's data analyst bot? Partial results?**

They get a notice with a trace link and nothing else. When the Claude Managed Agents event stream (beta, Anthropic Python SDK) delivers `session.status_terminated`, the bot's `relay_stream` function posts a message to the thread and returns, skipping both the summary and the file uploads:

```python
for ev in client.beta.sessions.events.stream(session_id):
    if ev.type == "session.status_terminated":
        trace = f"https://platform.claude.com/sessions/{session_id}"
        app.client.chat_postMessage(
            channel=channel,
            thread_ts=thread_ts,
            text=f"Session terminated unexpectedly. Trace: {trace}",
        )
        return
```

`app` is the Bolt for Python app, and `channel` and `thread_ts` identify the Slack thread. A `session.status_idle` event is handled differently: it breaks the loop, and the summary and files are then posted.